One request is enough to see the newest thing recorded in a Claude organization. It adds `limit=1` to the activities URL, sends the key in `x-api-key`, and sets `anthropic-version` to `2026-10-21`:

```bash
curl --fail-with-body -sS \
  "https://api.anthropic.com/v1/compliance/activities?limit=1" \
  -H "x-api-key: $ANTHROPIC_COMPLIANCE_ACCESS_KEY" \
  -H "anthropic-version: 2026-10-21"
```

The key has to hold the `read:compliance_activities` scope, and every key with that scope qualifies. The endpoint being called is the Activity Feed of the Compliance API.